Jupyter notebooks (`.ipynb` files) are stored as JSON, and that shapes how they are updated for version 1.x of the `anthropic` Python SDK. A text search for upgrade signals matches inside the JSON cell sources, so the edits are made to those source strings. Lines starting with `%pip install` are part of the cell source and are edited as well. After the changes, the file has to remain valid JSON.